The `max_wait_seconds` value in a wait tool entry (`wait_20261101`) is information for Claude, not a timer. The Claude Messages API tells Claude the number and does nothing to enforce it. Under async tools, supported on Claude Opus 4.8 and newer models, Claude calls `wait` to pause for a slow custom tool's result, and the application leaves that call unanswered while it waits. No connection is open during that time and the API measures no timeout, so keeping a wait within the declared number of seconds is the application's job.